**Thirteen web data tools in one Claude marketplace plugin**

Thirteen tools appear on the Claude marketplace page for Firecrawl, a plugin for searching and extracting web data. Grouped by name, four start with `firecrawl_research_`: `firecrawl_research_search_papers`, `firecrawl_research_inspect_paper`, `firecrawl_research_read_paper` and `firecrawl_research_related_papers`. Three start with `firecrawl_agent`: `firecrawl_agent` itself, `firecrawl_agent_status` and `firecrawl_agent_activity`. The remaining six are `firecrawl_search`, `firecrawl_search_feedback`, `firecrawl_developer_search`, `firecrawl_gov_search`, `firecrawl_scrape` and `firecrawl_find_tools`. Together the groups of four, three and six make up the full tool list of the plugin.